# A conversation about retiring a tool mid-session

Two engineers discuss an agent on the Claude Messages API. It uses async tools, where a call can get a running result first and a late result afterward.

**Ines:** Our `render_video` tool should stop taking calls partway through a session. Can I delete its definition?

**Marco:** Keep the definition and withdraw the tool with a `tool_removal` block. That block is part of mid-conversation tool changes, which are in beta.

**Ines:** One of our models doesn't have that feature.

**Marco:** There, answer each further call to the tool with a `failed` result saying that the tool is no longer available.

**Ines:** What about renders already in flight when I withdraw it?

**Marco:** Those calls still accept late results. Watch the wait tool, though, the one Claude uses to wait on async calls. Whenever a request has a running or late result, the wait tool has to be available after the last message, or you get a 400 error.

**Ines:** We defined `render_video` with a `tool_addition` block in the first place. Does that matter?

**Marco:** A custom tool defined that way can have async calls. On a message thread, however, expect a 404 `thread_not_found` error for its running and late results.

**Ines:** How do we get the result through?

**Marco:** Replay the conversation from your own copy in a new create request, the kind that starts a thread, and include the result. A create request takes every result that a request without `thread` takes. The new thread can expire as well, and on some threads each request with a later result hits the error again.